Rewritten tool arguments can disappear in the Claude Agent SDK even when `updatedInput` is correctly nested inside `hookSpecificOutput`. One cause is the permission decision that the `PreToolUse` hook returns next to it. Returning `'allow'`, returning `'ask'`, or omitting `permissionDecision` all preserve the modified input. The value that discards it is `'defer'`, so a hook that changes a tool call's input should never return `'defer'` in the same output.